**What can I actually build with the Claude Code Analytics API?**

*My VP wants numbers on whether Claude Code is paying off. What kind of reporting does this API support?*

The Claude Code Analytics API, part of the Admin API, gives you daily aggregated usage metrics for Claude Code users, and it suits exactly this kind of management reporting. Common uses include:

- Executive dashboards showing Claude Code's impact on development velocity
- Tracking individual and team productivity over time
- Monitoring spending patterns and allocating costs by team or project
- Finding which teams and users get the most value from Claude Code
- Supplying concrete ROI metrics to justify and expand adoption internally

The records include sessions, lines of code added and removed, commits, pull requests, and estimated cost per model. Only usage on the Claude API is tracked.